The multi-tenant event router is the fifth scenario in the rivet-sdk skill of the partner-built Zoom plugin in anthropics/knowledge-work-plugins. It uses one or more Rivet modules together with external token and state stores. Its flow has four steps: the router receives a webhook, resolves the tenant and token context, executes the routed API action, and persists audit and retry state.